The lead developer of a small education app calls Claude in three ways: direct HTTP requests from a backend, a service built on one of Anthropic's SDKs, and Claude Code. He wants to stop using stored keys, but he worries that a keyless method would work for only some of these paths or only with certain login systems.

Workload Identity Federation (WIF), generally available on the Claude Platform as of June 17, 2026, addresses both worries. It replaces static API keys with short-lived credentials, and it is compatible with any identity provider that complies with the OIDC standard. It also covers all Claude API endpoints, including when those endpoints are reached through Anthropic's first-party SDKs and through Claude Code. His one condition to check is that his identity provider is OIDC-compliant.